**Saw `billing_error` for the first time. Which HTTP status is that?**

*Our nightly job calling the Claude API stopped, and the SDK error's type was `billing_error`. Our status-based metrics are separate from those logs, so which code should I look for? Is it worth rerunning in a loop?*

Look for 402. A Claude API error with the type `"billing_error"` is an HTTP 402 response, and it signals a billing or payment problem. It is not retryable, so a loop won't clear it.

To match it in code, read the error type string: `.type` in Python, TypeScript, Ruby and PHP, `.errorType()` in Java, or `.Type()` in Go. Keep it apart from two neighbors. `"permission_error"` is a 403, and a monthly spend cap shows up as a 429 `"rate_limit_error"`.